**`ending_date` on Get Chat Project Usage**

`ending_date` marks the exclusive end of a date range on the Claude API's beta Get Chat Project Usage endpoint, available on Claude Enterprise plans with a `read:analytics` API key. It is a UTC date in YYYY-MM-DD format and is valid only together with `starting_date`. The value can be at most today and at most 366 days after `starting_date`. If omitted, it defaults to today, resolved once when the first page is served and reused for the remaining pages.

```
GET /v1/organizations/analytics/apps/chat/projects?starting_date=2026-03-01&ending_date=2026-03-08
```